User management has group endpoints that supply group IDs beginning with `rbac_group_`. The Plugins API, available only to Claude Enterprise organizations, uses those IDs in installation settings. An installation setting decides who can use an organization-owned plugin, and it can be set for the whole organization or for one group. To target a group, a developer first obtains that group's `rbac_group_` ID through user management.